**Q: I set a plugin to `not_available` in its installation settings, which should switch it off everywhere. Why does Claude still load it in Slack?**

Installation settings don't reliably stop a plugin that's in a Claude Tag Bundle, the object that gives Claude tools in Slack. Such a plugin can go on loading even when its settings mark it `not_available`, and the same is true when they limit it to a group of members. To stop it, remove the plugin from every place it was added, using the Claude Tag API (beta, Claude Enterprise only) and claude.ai. Even then, a session that was already running might hold on to the plugin.